**All I have from a production app is a proxy log of outbound URLs. Can that tell me how the app reaches Claude on Google Cloud?**

It can, because the hostname identifies the offering. Requests to `claude.googleapis.com` belong to Claude Models on Google Cloud (Anthropic managed), where Anthropic operates the Claude API. Requests to an Agent Platform host, for example `aiplatform.googleapis.com`, belong to Claude Models on Google Cloud (Google managed), where Google operates Claude models as part of Google Cloud's Agent Platform.

Watch for a third possibility. An app that sends an API key to `api.anthropic.com` isn't on either Google Cloud offering.

| Host in the log | Offering |
| --- | --- |
| `claude.googleapis.com` | Anthropic managed |
| `aiplatform.googleapis.com` | Google managed |
| `api.anthropic.com` with an API key | Neither |